A convincing fake login page fools one developer at a drone-mapping company, and his Claude sign-in may now be in someone else's hands. The head of engineering asks how a stolen sign-in could be made less useful next time.

Claude Enterprise organizations have their own IP allowlist, available in beta. It permits access to the apps that it covers only from specific IP ranges, which makes a stolen sign-in much harder for an attacker to use.

Owners and primary owners can set it up in claude.ai: open **Organization and access** under **Organization settings**, turn on the **IP allowlist** toggle, click **Add IP range**, then save and confirm. The list applies to the whole organization, owners included, so include the network you're connecting from. Anthropic recommends selecting **Allow owners to access this settings page from any IP address** to avoid lockout.